**Picking up an agent's output after a dropped connection**

A developer runs a desktop app for travel planners that shows a long-running agent's replies as they arrive. When the laptop changes networks, the connection drops, and after reopening it the app cannot tell which messages it has already handled.

The agent runs as a Claude Managed Agents session (a beta API under `client.Beta.Sessions` in the Go SDK), and reconnecting mid-session follows a fixed order:

1. Open the event stream with `client.Beta.Sessions.Events.StreamEvents`. It buffers events while the next step runs.
2. List the session's past events with `client.Beta.Sessions.Events.ListAutoPaging` and collect each event's ID.
3. Tail the live stream, meaning read new events as they arrive, and skip any whose ID was collected.

Because the stream is already open and buffering during the listing, an event can appear in both places. The collected IDs remove those duplicates.